So that a reviewing lawyer spends checking time on the citations that need it, Anthropic's claude-for-legal IP Counsel Plugin (`ip-legal`) labels each one by origin. The tags `[verify]` and `[verify-pinpoint]` mark citations supplied by web search or by the model's own knowledge, and these call for a check against a primary source before reliance. Traceable citations, labeled with the tool that retrieved them, are those obtained through the research connectors CourtListener or Descrybe.